A language school runs conversation practice in pairs and wants its class page to set up side rooms, send students into them and bring everyone back. Its developer uses the Zoom Meeting SDK Web Client View, controlled through the `ZoomMtg` global singleton, where these side rooms are called breakout rooms.

The Client View skill in the Zoom plugin for Claude lists these methods:

```javascript
ZoomMtg.createBreakoutRoom({
  rooms: [{ name: 'Room 1' }, { name: 'Room 2' }]
});
ZoomMtg.openBreakoutRooms({});
ZoomMtg.joinBreakoutRoom({ roomId });
ZoomMtg.leaveBreakoutRoom({});
ZoomMtg.closeBreakoutRooms({});
ZoomMtg.getBreakoutRoomStatus({
  success: (res) => console.log(res)
});
```

`createBreakoutRoom` takes a `rooms` array of objects, each with a `name`. Opening, closing and leaving take empty objects, while joining takes a `roomId`. To move a student, the developer calls `moveUserToBreakoutRoom` with a `roomId`; the skill's example reads `ZoomMtg.moveUserToBreakoutRoom({ oderId, roomId })`. `getBreakoutRoomStatus` reports through its `success` callback.